**Effort `max` and requests that only process tool results**

`max`, like `xhigh`, is an effort level in the Claude API, and neither one ensures thinking on every request of a tool loop. A request whose only job is to process tool results can skip thinking at any effort level. On models that support thinking with tool use, such as `claude-opus-5-5`, most of a loop's reasoning typically lands in the first request after user input, so later requests may come back without a `thinking` block.